Checking the frontmatter fields of a Claude Code slash command requires pulling the YAML out of the file first. One pipeline does this by printing the lines between the `---` markers and then deleting the first and last of them:

```bash
sed -n '/^---$/,/^---$/p' "$COMMAND_FILE" | sed '1d;$d'
```

An empty result leads to the message "No frontmatter to validate" and exit status 0. The script that works this way is validate-frontmatter.sh, shown as an example in testing-strategies.md, a reference of the command-development skill in Anthropic's plugin-dev plugin.